# Sharing a plugin eval report: published or local?

After `claude plugin eval` in Claude Code (v2.1.269 or later) runs a suite with at least one case, it writes `report.html` next to `aggregate-result.json` in `results/<timestamp>/` inside the eval directory. That directory is under the plugin when you passed a path, and under your current directory when you named the plugin. Whether a published copy exists too depends on how the run started.

| Your situation | What happens | To change it |
| :- | :- | :- |
| Signed in with a claude.ai subscription, and artifacts are available for your account | The report is also published as a private artifact, and the command prints `Published: <url>` | Pass `--no-publish` |
| A Claude Code session started the run, such as when you asked Claude to run the suite | The report stays local, and the `Report:` line says `kept local` | Add `--publish-report` to that command |
| No `Published:` line is printed, as with API-key authentication | The local file is the report | Share the file itself |

To skip publishing from your own shell:

```bash
claude plugin eval . --no-publish
```

To publish from a command that a session runs:

```bash
claude plugin eval . --publish-report
```

A local report is still easy to pass along. Everything lives in the single HTML file, which makes no external requests, so attaching it to a CI job or opening it from disk both work.

Recipients don't need a copy of the suite to follow it. Beneath each case's runs, the Prompt and Graders sections give the prompt and the rubric or pattern of every grader, showing what was asked and what counted as a good answer.